Training exposure is a stated caveat on the measurements in Anthropic's Claude Platform guide "Optimizing for cost and intelligence." Many of the benchmarks used there are public, so a model might have seen their tasks during training. Such exposure can raise scores and change costs, and the size of the effect can vary from one model or setting to another. Anthropic advises developers to treat the comparisons as a guide and to confirm them on their own tasks.